The Revnu connector does more than let Claude delegate go-to-market work to the Revnu AI growth agent. According to its Claude marketplace listing, Claude can also read the user's Revnu account. It can browse leads, pipeline and results, and it can see what is waiting for the user's review. For workflows that already exist, Claude can list them, pause them or delete them.